**How to Order the Startup of a Zoom Video SDK App on macOS**

These steps follow the "macOS Lifecycle Workflow" page in the video-sdk skill of the Zoom plugin, a Claude plugin for Zoom integrations. They take a macOS app from launch to the point where it is sending media.

**Step 1: Get the token.** Ask your backend for a token. This request comes first in the plugin's operational sequence, ahead of SDK initialization.

**Step 2: Initialize the SDK and its delegate/event bridge.** The delegate/event bridge is the connection that carries SDK events into your app, and it is set up by attaching delegates. The plugin places this work before the join, so both the SDK and the delegates are ready while the app is still outside the session.

**Step 3: Join the session.** The app joins with a user identity. The plugin's wording for this step is "Join session with user identity."

**Step 4: Wait for confirmation, then start media.** Media here means the camera, the microphone and share. The plugin's instruction is "Start media after join confirmation," which makes the confirmation, and not the join request, the point after which the app turns these on.

To check an implementation against this order, ask four questions. Did the token come from the backend before the SDK was initialized? Were delegates attached before joining? Did the join carry a user identity? Did camera, microphone and share begin only once the join was confirmed?